**`forceLoginMethod` and `forceLoginOrgUUID` in gateway policies**

`forceLoginMethod` and `forceLoginOrgUUID` do not belong in the settings that a Claude apps gateway delivers through its policies, the `managed` section of `gateway.yaml` that assigns settings by identity provider group. Including either key can make Claude Code exit at startup on machines that have an API key, an auth token, or `apiKeyHelper`, and this can happen even after developers sign in. The `"gateway"` value of `forceLoginMethod` goes in a managed source on the machine instead, such as `managed-settings.json`.